Before researching a crypto asset or wallet in depth, a user may first need to find the exact thing in question. That could be a token, an entity, an address label, a .eth domain or a .sol domain. Inside Claude, this lookup is called "Resolve names," and it is one of five capabilities described on the marketplace listing for the Nansen plugin.